**Google Cloud identity** is the connection type in Claude Tag's Federated agent access for Google Cloud APIs. Google Cloud accepts Claude's signed identity token through a workload identity pool and issues an access token for the federated identity. If you name a service account, the federated identity acts as that service account. Choose this type when Claude should call Google Cloud APIs under an identity you govern with IAM.